**Several teams are asking for connectors in Claude Enterprise, some with write access. Who gets a say, and what should I prepare for them?**

This falls under the Access decision, which covers surfaces and connectors. Alongside you as Owner, involve the people who lead or champion the teams using Claude, since they can speak to daily work and tooling. Also include those who answer for data risk and can sign off on connector access.

Prepare three things for that group: which groups get which surfaces and connectors, the order of the rollout phases, and the workflow behind each write grant. A write grant gives a connector permission to write, and a write-capable connector adds data risk, so have the workflow behind every such request ready to show.